**The seven IAM roles behind customer-owned storage on Amazon S3**

Enterprise Frontier Safeguards (EFS), which is in beta, offers customer-owned storage: a workspace's Sealed Safety Data is kept in a bucket in the customer's own cloud account. On Amazon S3, Anthropic reaches that bucket through seven IAM roles, each limited to one kind of work. Names follow the pattern `anthropic-efs-<RoleDigest>-<ending>`. `RoleDigest` is a 20-character value particular to the setup, and the ending is one of `ingest`, `read`, `maintenance`, `media-erasure`, `verify`, `transcripts`, or `review`.

Writing and reading Sealed Safety Data are split between two roles. Through `ingest`, Anthropic writes the data under `slab/` and `media/`, with `kms:GenerateDataKey` and `kms:Decrypt` on the bucket's KMS key. Through `read`, Anthropic reads and lists `slab/`, `media/`, and `slab-manifest/`, and this role holds `kms:Decrypt` alone.

Five roles have a second scope. Whatever `ingest`, `read`, `maintenance`, `media-erasure`, and `verify` may do at a prefix, they may also do at the same prefix beneath `safeguards-data/`. For example, `ingest` can write to `safeguards-data/slab/` as well as `slab/`. The bucket policy and the lifecycle rules extend to those nested prefixes too.

Every role restricts who may assume it. The caller has to be a role in Anthropic's AWS account, `804820989669`, with a name beginning `anthropic-storage-broker-`. The review role is the exception and expects the prefix `anthropic-review-broker-`. In addition, the caller must belong to Anthropic's AWS organization, present the customer's external ID, and present a source identity from the set that the particular role permits. The full policy for each role is in the setup file that the Claude Console provides.